**The server name argument in `claude mcp add`**

The server name given to Claude Code's `claude mcp add` command is a label you invent for a Model Context Protocol (MCP) server. In the command below it is `claude-code-docs`, but `docs` would behave identically:

```bash
claude mcp add --transport http claude-code-docs https://code.claude.com/docs/mcp
```

Claude Code puts the chosen name to two uses. It labels the server's tools in Claude's output, and it identifies the server in later commands such as `claude mcp remove`.